**A billed test that names the failing check**

When retries on another model keep missing out on the credit from a refusal's token and the cause is unclear, a test request to the Claude API can expose it. Expect a charge, because the test is billed. Send the fallback credit token with this setting:

```text
mode: "best_effort"
```

Then look at `reason` in the response. The technique applies to fallback credit, which is in beta under `fallback-credit-2026-07-01`.